# Review Notes: A Change Plan for Claude's Okta Email Mapping

**Context.** An admin submitted a plan to fix an email mismatch between SCIM provisioning and single sign-on (SSO) for Claude. The notes hold for Enterprise plans and Console organizations that use SCIM with Okta.

**Submitted plan:** edit the attribute mappings in the SAML app, run "Force Sync", and close the ticket.

**Note 1: state the scope.** The plan doesn't say how many people are affected. If most or all provisioned people fail, the problem is systemic and the SCIM attribute mapping is where to fix it. If only one or two fail, it is specific to those accounts, so compare Login and Email under Directory → People → [User] → Profile.

**Note 2: cover the second app.** This organization has separate OIDC and SAML Okta apps for Claude. The email attributes need to be aligned in both.

**Note 3: account for ghost seats.** Accounts first provisioned with the wrong email may remain and hold seats that nobody can use. If they fill all contracted seats, new logins hit an out-of-seats error despite the corrected mapping. Ask Claude Support to deprovision them, and allow for re-inviting or re-provisioning people afterward.

**Note 4: close the free-account path.** Organization creation was unrestricted, so some people may have made free personal Claude accounts, which Support removes. Turn on "Restrict organization creation" in Identity and access settings so that unprovisioned people see a clear error.

**Note 5: add an escalation step.** Contact Support if the attributes look identical but access still fails, if out-of-seats errors occur with contracted seats available, or to confirm which email Claude recorded during SCIM provisioning. Send the organization's domain, the affected person's email, and attribute mapping screenshots.